`ZOOM_ROLE` is a required environment variable in the iOS Meeting SDK reference of the partner-built Zoom plugin (anthropics/knowledge-work-plugins on GitHub). It sets the signature role, which has two values: `0` stands for attendee and `1` stands for host. The reference does not point to Zoom Marketplace or a Zoom API for this value. The app's business logic decides it.